Two reviewers who load the same file from a Claude Managed Agents memory store (public beta) and both save edits risk one erasing the other's work. Sending the hash seen at read time along with the write prevents that. If the first reviewer has already changed the content, the second request gets `409` (`memory_precondition_failed_error`), which is the signal to re-read and retry against fresh state. In Python, the hash travels in the `precondition` argument of `memories.update`.

```python
mem = client.beta.memory_stores.memories.retrieve(memory_id, memory_store_id=store.id)
client.beta.memory_stores.memories.update(
    mem.id,
    memory_store_id=store.id,
    content=mem.content + "\nDates are ISO-8601.",
    precondition={"type": "content_sha256", "content_sha256": mem.content_sha256},
)
```